**Q: Does the Kiteworks MCP Server let an assistant look up details on every user in our Kiteworks instance? That's how I read "user information."**

The listed feature is narrower than that. In the Claude marketplace listing for the Kiteworks MCP Server, the User Information feature is described as "Access current user details and authentication status." That gives an AI assistant two things through the Model Context Protocol (MCP): the details of the current user and the authentication status. Looking up other users is not among the key features that the listing names, which otherwise cover file management, folder operations, search, and OAuth 2.1 security.